**Q: If my enforcement playbook already names our approvers, will the ip-legal interview skip asking me again?**

Yes, that is how the cold-start-interview skill in the claude-for-legal ip-legal plugin is written. It tells Claude to read each document you share and extract the positions: approval thresholds, enforcement triggers, open source acceptable-use and clause defaults. For each question in Part 4 (enforcement posture) and Part 5 (escalation), Claude is to check whether a document already answered it, skip those that were answered, and confirm any that are ambiguous. The documents are then listed under a `Seed documents reviewed` subsection of `## IP practice profile`, so you can see what the skill extracted from.